Dmitri wrote a Rust helper that prints his company's Anthropic spending caps, and it accepts `BetaSpendLimit` values. When he pointed it at the call for effective limits, he got a type mismatch.

The mismatch comes from the return type. In the Anthropic Rust SDK, effective spend limits have their own beta sub-resource, `client.beta().organization().spend_limits().effective()`, whose only method is `list`:

```rust
// params: EffectiveListParams
client.beta().organization().spend_limits().effective().list(params).await
```

It takes `EffectiveListParams` and sends `GET /v1/organizations/spend_limits/effective`. The awaited result is `Page<BetaSpendSummary>`, so the items are spend summaries and not `BetaSpendLimit` records. Dmitri needs a second helper written for `BetaSpendSummary`. His existing one still suits `spend_limits().list(SpendLimitListParams)`, which does return `Page<BetaSpendLimit>`.